Curious about a footnote, the developer of a camping gear comparison app wonders why Claude's internet lookup is labeled eligible for Zero Data Retention while its newer versions carry an exception.

The web search tool is eligible for Zero Data Retention (ZDR), with restrictions that apply to Covered Models. The exception concerns `web_search_20260209` and later versions: by default they are not eligible for Legacy ZDR, EFS ZDR or HIPAA readiness. Dynamic filtering is the reason. In those versions Claude writes and runs code that filters search results before they reach the context window, and that behavior is on by default.

Filtering can be switched off in the tool definition of a Messages API request:

```json
{
  "type": "web_search_20260209",
  "name": "web_search",
  "allowed_callers": ["direct"]
}
```

With `"allowed_callers": ["direct"]`, Claude calls web search directly, and the token reduction that filtering brings to search-heavy requests is given up.